Checking code before it is committed can take one agent or two, depending on what changed. For general quality, the README of Anthropic's PR Review Toolkit plugin (`pr-review-toolkit`) points to code-reviewer. When error handling was changed, it recommends a second pass from silent-failure-hunter, an agent that analyzes things such as silent failures in catch blocks and missing error logging.